tldraw is a drawing and diagramming plugin listed on the Claude marketplace at claude.com/marketplace/plugins/tldraw. Its tagline reads "Let Claude sketch, draw, and diagram with you." The listing describes the combination of tldraw and Claude as a way to draw and diagram while working, and the page carries an "Add to Claude" link.